**Q: We tweaked our grader last week. Can I still chart this week's Claude eval scores against last month's? More generally, how do we keep results repeatable?**

Scores from before and after a grader change are not comparable. The grader is the function that turns a model output into a score, so changing it changes what the number means. Treat last month's scores and this week's as separate series.

Three practices keep an eval reproducible over time:

1. Pin your dependencies.
2. Version the case set and the grader together, so that each score is tied to a known pairing of cases and scoring logic.
3. Specify the environment the eval runs in.

With those recorded, you can tell whether two runs shared the same setup before you put their scores side by side.